**Q: If I hand Claude something in Slack, how do I know it's making progress? And can my teammates see it?**

Watch the thread. While Claude Tag (Claude in Slack channels, on Team and Enterprise plans) works on a task, it posts a checklist there as it goes. For a latency investigation, you might see "Done: Pulled p99 latency from Datadog" and "Done: Diffed deploy 4f2c1 against main", followed by "In progress: Opening a pull request with the fix…". Your teammates can follow along too, because the whole exchange stays visible to the channel: your request, Claude's checklist, and the results it reports back.